**Q: Which version strings do I use for Claude's web search and web fetch on a Foundry "Hosted on Azure" deployment?**

Use the basic version of each: `web_search_20250305` for web search and `web_fetch_20250910` for web fetch. Microsoft Foundry's Hosted on Azure option takes only those, which rules out the `_20260209` web search version with dynamic filtering.

For comparison across platforms, web search is GA on the Claude API, Claude Platform on AWS, Google Cloud Vertex AI and Foundry, and Amazon Bedrock doesn't have it. Vertex AI carries the same restriction to `web_search_20250305`. Web fetch has a smaller footprint: it is GA on the Claude API, Claude Platform on AWS and Foundry, and missing from both Bedrock and Vertex AI.